A travel itinerary app written in Java sends plain requests that say nothing about reasoning. Its developer is upgrading from Opus 4.8 to Claude Opus 5 and assumes that saying nothing will still mean the model answers without reasoning first.

That assumption breaks on the new model. On Opus 4.8 and Opus 4.7, omitting `.thinking(...)` from the `MessageCreateParams` builder in the Claude Java SDK means no thinking. On Claude Opus 5, thinking is on by default, so the same omission runs adaptive thinking, the mode in which Claude decides when and how much to think.

For Claude Opus 5, leaving the call out and writing the line below are equivalent:

```java
.thinking(ThinkingConfigAdaptive.builder().build())
```

On Opus 4.8 or Opus 4.7, that explicit line is what turns adaptive thinking on, so an app that wants reasoning on all three models can include it everywhere.